The Sean Ellis test is one of two litmus tests for product-market fit offered in Anthropic's "The Founder's Playbook: Building an AI-Native Startup." A founder asks active users a single question: "How would you feel if you could no longer use this product?" If more than 40% answer "very disappointed," the guide counts the result as a meaningful indicator of product-market fit. The other litmus test in the guide is the effort test.